A request that worked on Claude Opus 4.6 can come back as a 400 error once it is pointed at a model from Claude 4.7 onward. If the Messages API request body still holds `budget_tokens` alongside `thinking.type: "enabled"`, that setting explains the rejection: those models do not accept it at all. Switching to adaptive thinking is the fix. The setting behind the error is extended thinking, a legacy fixed-budget feature that is deprecated on Claude Platform.